# Worked example: reviewing deprecated and retired Opus models

A team wants a report of the models in the `opus` line that are leaving service or have left it. It uses the `anthropic_models` data source from the Anthropic Terraform provider.

```hcl
data "anthropic_models" "leaving" {
  model_lifecycle = ["deprecated", "retired"]
}

output "opus_leaving" {
  value = [
    for m in data.anthropic_models.leaving.items : {
      id              = m.id
      model_lifecycle = m.model_lifecycle
      created_at      = m.created_at
      deprecated_at   = m.deprecated_at
      retires_at      = m.retires_at
    } if m.line == "opus"
  ]
}
```

The `model_lifecycle` argument accepts up to 3 stages out of `active`, `deprecated` and `retired`. The team names `retired` because those models appear only on explicit request. Omitting the argument would give `active` and `deprecated` models, and an empty list would match nothing.

The filter tests `line` because a line should not be inferred from the `id`. One line can span several versions, as `opus` does for Claude Opus 4.5 and Claude Opus 4.6. The other available values are "haiku", "sonnet", "fable" and "mythos", more lines may be added, and a model with no line has `null`.

All three dates are RFC 3339 strings. `deprecated_at`, the time of the most recent deprecation, is populated in every row here, since it is `null` only while a model is `active`. An epoch value in `created_at` can mean that the release date is unknown.

Suppose one row is `deprecated` with a `retires_at` in the past. The team records that retirement as overdue and not as done, because the lifecycle stage is the retirement signal. A future `retires_at` can still be revised, and a `null` on a `deprecated` model means that no retirement is scheduled.